**Compaction, tool-result clearing and memory**

Compaction, tool-result clearing and memory are three context engineering strategies with first-party support in Anthropic's API. Compaction replaces a long conversation with a summary, clearing drops old tool results that can be fetched again, and memory stores notes outside the context. Each one deals with context growth by keeping the agent's working set small enough that the window does not fill. As a result, models with a 200K-token window do not stop mid-task, and models with a 1M-token window do not degrade.